**`< file` and other ready-at-startup inputs for `ant`**

A `< file` redirect gives Anthropic's `ant` CLI a JSON or YAML request body for the Claude API that is available the moment the command starts. Heredocs and here-strings (`<<<"$body"`, in bash and zsh) share that property. Readiness matters because `ant` checks stdin a single time, waits at most 10 ms, and skips stdin entirely if nothing has arrived. Output from a running command, as in `cmd | ant ...` or `ant ... < <(cmd)`, may not be there in time.

```sh
ant beta:agents create < agent.yaml   # agents are a beta resource
```